**After `get_final_message()`, how do I pull out just the text?**

*Python. I've asked `claude-opus-5-6` for a very long write-up and now hold a message object, but printing it dumps the whole structure.*

A `Message` from the Claude Messages API keeps its output in `content`, an array of blocks. Loop over the blocks, check that `block.type` is `"text"`, and print `block.text`. With the Anthropic Python SDK the whole flow looks like this:

```python
import anthropic

client = anthropic.Anthropic()

with client.messages.stream(
    max_tokens=128000,
    messages=[{"role": "user", "content": "Write a detailed analysis..."}],
    model="claude-opus-5-6",
) as stream:
    message = stream.get_final_message()

for block in message.content:
    if block.type == "text":
        print(block.text)
```

The message is collected inside the `with` block and read after it. Streaming is used here because the SDK requires it for large `max_tokens` values, to avoid HTTP timeouts.